Two declined requests can end differently even though both opted in to the same setting. One falls in a refusal category that has a recommended fallback model, so that model answers it inside the original call. The other falls in a category with no recommendation and remains refused. This split describes the `"default"` form of server-side refusal fallbacks, written `Fallbacks = new Default()` in the Anthropic C# SDK. It needs the `server-side-fallback-2026-07-01` beta, and only the Claude API and Claude Models on Google Cloud (Anthropic managed) are documented as offering it.